Listen first, then speak: that order matters when Python code asks an agent on a self-hosted Claude Managed Agents server a question. Events emitted before a stream opens are not delivered on it, so the `user.message` goes out only after `client.beta.sessions.events.stream` is open. The answer is in the text blocks of `agent.message` events.

```python
with client.beta.sessions.events.stream(session_id) as stream:
    client.beta.sessions.events.send(
        session_id,
        events=[
            {
                "type": "user.message",
                "content": [{"type": "text", "text": "Name your last command."}],
            },
        ],
    )
    for event in stream:
        match event.type:
            case "agent.message":
                for block in event.content:
                    if block.type == "text":
                        print(block.text, end="")
            case "session.status_idle":
                if event.stop_reason.type != "requires_action":
                    break
            case "session.status_terminated":
                break
```